**Two ways to deliver interim output after an empty response**

A test run has reported its first half, the second half is unfinished, and Claude's empty reply was dropped from `messages`. With async tools on the Claude Messages API, the application has two options. It can hold the interim output until the final result. If the output is needed sooner, it can resend the request and send the output as a late result, a further `tool_result` for the call, once Claude responds. Editing the existing block is ruled out when that block is the call's first running result, where output doesn't belong.